A hotel booking company is porting a service to Java. In the old version, written with another Claude SDK, a schema limiting guest count with `maximum` worked without complaint. In the Java version, the same limit causes a failure before any request is sent.

The cause is a difference in how the SDKs handle structured outputs, Claude Platform's feature for schema-shaped JSON responses. Most SDK helpers transform a schema with unsupported features: they remove constraints such as `minimum`, `maximum`, `minLength` and `maxLength` and copy them into field descriptions. The Claude Java SDK does no such rewriting. Its local schema validation, which `outputConfig(Class<T>)` runs on the schema derived from your class without sending a request, rejects unsupported constraints.

To get past the error, the developers should take the unsupported constraint out of the Java schema class so that the derived schema fits the supported subset of JSON Schema.